**Reply to a developer: adding verbosity and latency to a pass/fail eval**

> "My Claude app's hill-climbing eval only records pass or fail. I want to track judged quality, verbosity and latency too, but keep optimizing pass rate at the same cost. What do I change?"

Two files in your `/claude-api hillclimb` directory are involved: `_state.json` (loop state and report config) and `results.jsonl` (one row per case per rep).

First, turn `grade` into a dict. A bare bool or number is valid, but several metrics need `{metric_id: number}`. The judge's reasoning can sit next to it in `explanation`, an optional key for judge-kind metrics that uses the same ids:

```json
{"id": "case_17", "rep": 0,
 "grade": {"pass": 1, "quality": 7.2, "verbosity": 3.0},
 "explanation": {"quality": "Cites two sources; balanced."},
 "latency_s": 12.4}
```

Your existing `id` key can stay, as `prompt_id`, `id` and `case_id` are all accepted. Perf keys get no such leniency: write `latency_s`, `tool_calls` and `web_searches` exactly.

Second, describe the metrics. If you omit `metrics`, the report infers them from the union of grade keys. Declare the list to mark verbosity as smaller-is-better with `"better": "lower"`:

```json
"metrics": [
  {"id": "pass", "kind": "binary", "label": "Pass"},
  {"id": "quality", "kind": "judge"},
  {"id": "verbosity", "kind": "float", "better": "lower"}
],
"perf_fields": [
  {"id": "cost_usd", "label": "Cost", "unit": "$"},
  {"id": "latency_s", "label": "Latency", "unit": "s"}
],
"goal": {"target": "pass", "direction": "higher", "hold": ["cost_usd"]}
```

The `goal` line states your objective. Its `target` refers to the `pass` entry in `metrics`, and the held `cost_usd` refers to the entry in `perf_fields`.